Four kinds of document can supply the requirement behind a nonconformance report. Roughly from most often correct to least, they are customer drawings, internal specifications, clauses of a standard, and requirements on a customer's purchase order. Whichever one applies, the requirement has to meet three tests: it is stated, it can be measured, and it can be located in a document. This definition and ranking come from ncr-writeup, the nonconformance-writing skill in Anthropic's Claude for Manufacturing plugin.